**How a dev server learns its new port after a conflict**

When Claude moves a preview server to another port in the Claude Desktop Code tab, the new number reaches the server in two ways. If the start command's arguments, listed under `runtimeArgs` in `.claude/launch.json`, contain a `--port` or `-p` value, Claude rewrites it to the new port. The assigned number is also provided through the environment. Write the server so that it takes its port from that environment variable, which is named `PORT`.